`is_relative_to(ROOT)` confines a file path from a Claude API tool input to the project root in Python. The `path` is untrusted model output that schema validation does not check. Resolving it first catches `..`, absolute paths and symlinks. Rejected paths get an error `tool_result`, and accepted ones reach the application's `run_tool` function as `str(target)`.

```python
ROOT = Path.cwd().resolve()

for block in tool_uses:
    args = block.input  # already validated
    target = (ROOT / args["path"]).resolve()
    if not target.is_relative_to(ROOT):
        tool_results.append({"type": "tool_result", "tool_use_id": block.id, "is_error": True,
                             "content": "path escapes the project root"})
        continue
    tool_results.append({"type": "tool_result", "tool_use_id": block.id,
                         "content": run_tool(block.name, {**args, "path": str(target)})})
```